**Newbie here. A thread quit with a rate limit message while several teams were running sessions. Does it restart if I message the agent right away?**

Give it a minute first. Claude Managed Agents (beta) limits how much all of your organization's sessions do each minute. A thread that meets this limit stops, and its own stream gets a `session.error` whose message names a rate limit. This can happen to a thread in a workflow run, which is the execution of a program an agent writes to run many agents. Wait a minute, then ask the agent to continue.

Async tools change the behavior: a tool call that meets this limit is retried by the server instead.